Nadia's support team has a long-running thread with Claude about a billing bug. An admin added Asana access this morning, yet Claude hasn't touched it in that thread. Meanwhile a teammate who opened a fresh thread in the same channel got a task filed straight away.

This difference is expected in Claude Tag. New threads pick up a newly added connector, such as the Asana connector, on their own. In an existing thread, a user has to ask Claude to use the service by name. Nadia can stay in her thread and name Asana in the request:

```text
@Claude use Asana to file a task for this billing bug
```

Her other option is to start a new thread in a channel where the connector is on. There, asking `@Claude what can you access from this channel?` lists Asana once the connector is live.